# How to Filter and Sort on Notion Formula and Rollup Properties

This procedure follows the Notion API reference in the notion-api skill of Anthropic's claude-tag-plugins repository. It applies to `POST /data_sources/{id}/query`, which returns the rows of a data source as page objects.

1. **Find the property.** A data source's `properties` maps each name to `{id, type, <type>: {config}}`, and a page's `properties` maps each name to `{id, type, <type>: <value>}`. Note both the name and the type, since a filter is keyed by the two.

2. **For a `formula`, choose the filter key.** The value shape is `{formula: {type, string|number|boolean|date}}`, while the filter options are `string`, `number`, `checkbox` and `date`. Note that the value list says `boolean` where the filter list says `checkbox`. Nest the matching condition inside your choice.

3. **For a `rollup`, choose among five options.** The value shape is `{rollup: {type, number|date|array, function}}`. Filter with `number`, `date`, `any`, `every` or `none`, and nest the condition that belongs to the target type.

4. **Join several conditions.** Each `c` below stands for one condition, and nesting is allowed to two levels.

```
{"and": [c1, c2, ...]}
{"or": [c1, c2, ...]}
```

5. **Add an order.** A sort names either a property or a timestamp, plus a direction.

```json
[{"property": "Name", "direction": "ascending"}]
[{"timestamp": "last_edited_time", "direction": "descending"}]
```

If the schema also includes a `verification` property, remember that it is read-only.